**How should I organize a client wrapper for the Claude Enterprise Spend Limits API? One module, several?**

Two modules match its shape, because the API's eight endpoints divide evenly across two resources. The first resource is spend limits, with four endpoints under `/v1/organizations/spend_limits`. They read members' effective limits and period-to-date spend, fetch a limit by ID, and set or clear a per-user override. The second is spend limit increase requests, with four endpoints under `/v1/organizations/spend_limit_increase_requests`. Those list members' requests for a higher limit, read a single request, and approve or deny it. Both resources are for Claude Enterprise organizations only and authenticate with an Enterprise Admin API key.